Priya administers Claude for a logistics company on Claude Enterprise. Each quarter she types up an inventory of where the teams' plugins are kept, and she would rather have a script do it.

The List Plugin Marketplaces endpoint of the Claude API produces that inventory. A plugin marketplace is the place where Plugins live, and the endpoint returns the organization's own marketplaces and members' personal ones, newest first. Her script sends a GET request to this URL:

```
https://api.anthropic.com/v1/organizations/plugin_marketplaces
```

No request body is needed, and the basic call carries no query parameters, so it returns up to the default 20 items per page. One exception applies: a key with no organization of its own must always pass `organization_id`. The Plugins API serves Claude Enterprise organizations only. It is unavailable to Claude Platform (Claude Console) organizations and to organizations with HIPAA readiness enabled.